The ticket-triage skill (`/ticket-triage`) in Anthropic's customer-support plugin, part of the anthropics/knowledge-work-plugins repository, includes a template for the initial response to a billing ticket. It opens by acknowledging that billing issues need prompt attention and then branches on complexity. A straightforward issue gets the resolution details, while a complex one gets notice of an account review and a timeframe for the answer.

```
I understand billing issues need prompt attention. Let me
look into this for you.

[If straightforward: resolution details]
[If complex: "I'm reviewing your account now and will have
an answer for you within [timeframe]."]
```